**PingFederate shop here. Which version handles ID-JAG for MCP, and which connection types are involved?**

PingFederate 13.1 and later. Ping Identity is listed as Available for both roles in the MCP Enterprise-Managed Authorization extension: issuing the Identity Assertion JWT Authorization Grant (ID-JAG) as the enterprise identity provider, and accepting it as the MCP server's authorization server.

Each role uses a different connection type. To issue ID-JAGs, PingFederate performs token exchange on an SP connection. To accept them, it uses an OAuth assertion grant IdP connection. If the other half of your flow comes from a different vendor, compare the IETF ID-JAG draft revision that each one targets, since implementations track different revisions.